A podcast network gave its transcript-viewer service broad access to Claude Platform on AWS, then denied `aws-external-anthropic:Create*`, `Delete*` and `Archive*` to make it harmless. A bug in the viewer nevertheless sent an event into a session and deleted one of the session's resources.

Both calls were authorized by the IAM action `UpdateSession`, which none of those wildcards match. It covers these routes:

```text
POST /v1/sessions/{id}
POST /v1/sessions/{id}/events
POST /v1/sessions/{id}/resources
POST /v1/sessions/{id}/resources/{id}
DELETE /v1/sessions/{id}/resources/{id}
POST /v1/sessions/{id}/threads/{id}/archive
```

Any write to the events, resources or threads of an existing session falls under this action, even when the HTTP method is `DELETE` or the path ends in `/archive`. With only the three wildcards denied, the viewer can still send events, add or remove resources and archive threads. Adding a denial for `aws-external-anthropic:UpdateSession` blocks those routes.